Midway through an AI workshop, a high school department chair gets a question about something the group covered near the start. She would like to return to that part without tapping backward through slide after slide while twenty colleagues wait.

The deck in the Claude Academy course "AI Fluency for pK-12: Train the Trainer" offers three ways to move around. The Back and Next buttons step through the slides, and the arrow keys on her keyboard do the same. The "Jump to section" menu is the third option, and it suits her situation, since she can pick the section she wants from the menu. She uses these controls while presenting the deck from the lesson "Deck and facilitator guide."